After a round of cost cutting, Marco's bill for a data-analysis assistant on the Claude API dropped, but analysts began saying that answers arrive more slowly. He suspects a bug.

The slowdown may be an expected trade. Several Claude API cost-reduction techniques accept added latency in exchange for lower cost, and three do so most obviously. The Batch API defers non-interactive work to an async queue. Deferral with `tool_search` marks tool schemas with `defer_loading`, which adds a search step before the model uses a tool. Code execution adds round-trips to a sandbox.

Marco should check which of the three he adopted and whether someone is waiting on each response. The Batch API fits only when no one is waiting, since a synchronous chat cannot absorb its 24-hour window. Tool search is overhead below roughly 10K schema tokens, and code execution only adds tokens when there is nothing to extract or compute.